A chemistry homework helper keeps a lookup table that maps question difficulty to a `budget_tokens` value. Every time the team adopts a newer Claude model, someone asks whether the table is still the right way to decide how deeply Claude reasons.

For new models, the effort parameter does that job. On February 5, 2026, Anthropic announced that effort replaces `budget_tokens` for controlling thinking depth on new Claude models. On the same day, effort stopped requiring a beta header and gained support for Claude Opus 4.6.

The parameter was not brand new. It launched in beta for Claude Opus 4.5 on November 24, 2025, as a way to control token usage by trading response thoroughness against efficiency. A team moving the helper to Opus 4.6 would retire the table and set effort instead, favoring efficiency for quick lookups and thoroughness for multi-step problems.